Sometimes hook code in a browser driver decides that Claude's call should be refused. Hooks for the beta browser toolset in Anthropic's Python and TypeScript SDKs sit in an override of the driver's `execute` method, and the refusal is signaled with an error. TypeScript code throws it and Python code raises it. The error to use is `ToolError`.